**Q: The `start.sh` in the claude-quickstarts self-hosted sandbox demos throws away my API key. That looks like a bug. Should I delete the line?**

Leave it in, because it is deliberate. The line is:

```
unset ANTHROPIC_API_KEY ANTHROPIC_AUTH_TOKEN
```

It appears in the `start.sh` of all four poller demos (`docker/`, `docker-memory/`, `archil/` and `openshell/`), and `openshell-policy/start.sh` does the same. In these demos a self-hosted environment is a work queue that a host process polls, and the sandbox host runs on the environment key alone. The demos' runbook says plainly: "Don't 'fix' that." If the script complains with `set ANTHROPIC_ENVIRONMENT_KEY`, the environment key is neither in `.env` (uncommented) nor exported in that shell.